When you write to the Anthropic account team for approval as an Enterprise Frontier Safeguards (EFS) platform, include your organization's name, your decision on using your own encryption key, and an identifier for every Google Cloud project that will call Claude with EFS. That identifier differs from the project ID you typed while linking. For this beta on Claude models on Google Cloud (Google managed), the team wants the project number, which gcloud returns when given the ID:

```bash
gcloud projects describe PROJECT_ID --format='value(projectNumber)'
```